A head of research has a long list of companies reporting in the same week and wonders whether to hand the whole list to one agent run or split it up.

The README of the Earnings Reviewer managed-agent template, in Anthropic's `anthropics/financial-services` repository, says to split it: fan out across the coverage list from one's own orchestration layer, with one session per ticker. The firm's workflow system therefore loops over the companies it covers and opens a separate session for each. Every session receives a steering event, the instruction that tells the agent what to work on. The repository gives this agent's form as:

```
Process earnings: <ticker> <period>
```

For examples of steering events, the README points to `steering-examples.json`, which ships with the template.